Ines maintains an internal tool at a publishing house and is sketching a function that fetches a file Claude made during a conversation. Her first draft asks callers for the chat's id, the message's id and the file's name, and she wonders whether all three are needed.

The Compliance API's download endpoint for Claude-generated files needs less. Its route, `GET /v1/compliance/apps/chats/generated-files/{claude_gen_file_id}/content`, has exactly one path parameter: `claude_gen_file_id`. This is a string holding the generated-file id, which looks like `claude_gen_file_abc123`. No chat id appears in this path.

Ines can therefore give her function a single string argument for the file and insert it between `generated-files/` and `/content`. The endpoint then returns the binary content of that file, which the assistant created through tool use.